In a design review for an insurance-claims drafting tool, one engineer talks about "the request field" and another about "the SDK piece," and both believe that they mean the same way of recovering from a declined request. They are describing two separate mechanisms on Claude Platform.

Server-side fallback is requested through the `fallbacks` field on the Claude API, and that field has its own rules. Client-side fallback is middleware in the Claude SDKs, and the middleware follows its own retry rules. Knowing the rules for one does not tell the team how the other behaves. If they choose the middleware, they take its retry rules from the Client-side fallback reference, which also gives its names and options in each SDK. If they choose `fallbacks`, the Server-side fallback requests reference applies.